# Opus 5.6 and Sonnet 5.6 Arrive in Claude Code 2.1.354

Claude Code is Anthropic's agentic coding tool for the terminal and IDE. Version 2.1.354 added two models and made them the default Opus and Sonnet on most plans and providers. Claude Opus 5.6 has the ID `claude-opus-5-6`, a 1M context, and a price of $4/$20 per Mtok (million tokens). Claude Sonnet 5.6, `claude-sonnet-5-6`, also has a 1M context and costs $2/$10 per Mtok. At that release, neither was available yet on Amazon Bedrock's Mantle endpoint (`bedrock-mantle`).

Existing choices were treated according to where they were stored. A pick of Opus 5.5 or Sonnet 5.5 saved to a user's account moved to 5.6, although on Enterprise this happens only once an admin allows it. Model IDs written in settings stayed as they were. One command returns to the earlier Opus:

```
/model claude-opus-5-5
```

Effort starts at medium on Opus 5.6 and Sonnet 5.6. An effort level or auto-compact window saved for Opus 5.5 or Sonnet 5.5 does not carry over, and is set again with `/effort` or `/autocompact`.

The release also changed the default Opus to one that requires data retention, unless the organization is confirmed for zero data retention with it. Setting `ANTHROPIC_DEFAULT_OPUS_MODEL` is the way to stay on Opus 5.5.

Fast mode for Opus 5.6 was added on Google Cloud's Agent Platform (Vertex) and on Claude Models on Google Cloud (Anthropic managed). Where Opus 5.6 can't run fast, a new terminal or VS Code session with fast mode on stays on Opus 5.5; picking Opus 5.6 in the model menu switches it.